Reading every skill before distributing it is the administrator's job in Claude for Government, whether the skill arrives by itself or as part of a plugin. For plugins, the reason lies in what gets validated: how the files are packaged is checked, while what the skills say is not. That limited check is the one the **Plugins** card applies when a plugin package is uploaded.